**I thought Claude Code only remembers things I write into CLAUDE.md myself. Why do I have memory files I never created?**

Those come from auto memory, a Claude Code feature that lets Claude accumulate knowledge across sessions without you writing anything. Claude saves notes for itself as it works and records each note's kind in a `type` field in the memory file's frontmatter. There are four kinds:

- `user`: your role, expertise, and working preferences
- `feedback`: corrections you give Claude and approaches you confirm
- `project`: ongoing work, deadlines, and decisions that Claude can't derive from the code or git history
- `reference`: where to find information outside the project, such as an issue tracker or dashboard